**A shell command that neither runs nor prompts for approval**

A user of Claude Desktop on 3P with Microsoft Foundry can see a shell command stopped in the Claude tab without Claude asking whether to go ahead. In a **Manual** mode session on version 19.39161.1 or later, this is what follows when the inference provider reviews the command and flags it. Both effects, the command not running and the user not being asked, are the result of a flag from the provider's review of shell commands.